**Q: I'm new to this. What is a "telemetry destination" in the Claude API, and does each workspace get exactly one?**

In the Claude API's beta organization endpoints, a telemetry destination is an OpenTelemetry export target with four parts: an OTLP/HTTP endpoint, the request headers sent with every delivery to that endpoint, a setting for what the exported spans contain, and the set of workspaces it covers.

There is no one-to-one pairing with workspaces. A destination belongs to the organization, and a workspace's spans go to every enabled destination that covers that workspace. If two enabled destinations both cover your production workspace, both receive its spans. A disabled destination receives nothing, even for workspaces it covers. You register destinations with `POST /v1/organizations/telemetry_destinations`.